**Anatomy of a streamed `user.message` event on Amazon Bedrock**

A Managed Agents session on Amazon Bedrock reports its activity as events, and the beta Stream Events endpoint sends them to a client as server-sent events. One of the event types represents a user message in the session conversation. A 200 response can hold an event such as this one:

```json
{
  "id": "sevt_011CZkZGPp1iBcp4kaQSihUm",
  "content": [
    {
      "text": "Summarize claim 2291.",
      "type": "text"
    }
  ],
  "sent_by": {
    "arn": "arn:aws:iam::111122223333:role/ExampleRole",
    "role_id": "AROAEXAMPLEID",
    "type": "role_actor"
  },
  "type": "user.message",
  "processed_at": "2026-03-15T10:00:00Z"
}
```

The top-level `type`, here `user.message`, says which kind of event this is. Four more fields accompany it: `id`, `content`, `sent_by` and `processed_at`. The identifier in this sample begins with `sevt_`, and `processed_at` holds the timestamp `2026-03-15T10:00:00Z`.

The message itself is in `content`, which is an array of blocks. This array has one text block, an object whose `type` is `text` and whose `text` value is the sentence "Summarize claim 2291."

The `sent_by` object describes the sender. In this event the sender is an AWS IAM role, marked by the type `role_actor`. The role is identified twice: by an `arn` (`arn:aws:iam::111122223333:role/ExampleRole`) and by a `role_id` (`AROAEXAMPLEID`).

The key `type` therefore appears at three levels of the same event. At the top it names the event, inside `content` it names the block, and inside `sent_by` it names the kind of sender.